**Discovery mechanisms for MCP authorization servers**

OAuth 2.0 Authorization Server Metadata (RFC 8414) and OpenID Connect Discovery 1.0 are the two discovery mechanisms recognized by the Model Context Protocol (MCP) authorization specification, version 2026-07-28. They give a client the information it needs to interact with an authorization server, the component that issues access tokens. An MCP authorization server MUST provide at least one of them, while an MCP client MUST support both.